AWS credentials replace Compliance Access Keys and Admin API keys for a Claude Platform on AWS organization using the Compliance API, so it creates neither key. Reading the Activity Feed depends on the caller holding the `ListComplianceActivities` IAM action. Enabling the API comes first, either through an Update Compliance Settings call made with AWS credentials or through the **Compliance API** toggle, which someone with the Admin role turns on from the Claude Console's Compliance page. Whichever is chosen, the IAM principal needs `UpdateComplianceSettings` on `Resource: "*"`.